A marketplace for stamp collectors wants its Claude-based assistant to do two things it cannot do by talking alone: read prices from the site's own listings service and look up auction news on the web. The developer assumes that both jobs need separate custom integrations.

One Claude Platform feature covers both. Tool use, also called function calling, connects Claude to external tools and APIs, and the callable functions have two origins. Some are defined by the developer, such as a listings lookup passed with an `input_schema`, which the marketplace's application runs. Others are provided by Anthropic, such as `web_search`, which Anthropic runs on its infrastructure.

In either case Claude determines when to make the call from the user's request and the tool's description, and it returns a structured call. The team writes the listings function and uses Anthropic's web search tool for the news.